Owner-managed settings are channel settings that an organization owner controls in claude.ai, and certain ones, such as a restricted runner pool, stop a removal through the Claude Tag API (beta, Claude Enterprise organizations only). The request removes nothing and returns `400` without an `error_code`, whether Claude is on or off. Ask an organization owner to remove the Slack channel in claude.ai instead. Plugins, skills, and channel managers aren't among the blockers.